**Moving scheduled work from the hosted service to your own server: questions and answers**

*What does a scheduled deployment do on self-hosted Claude Managed Agents?*
It runs an agent at times you set. Each time the schedule comes due, your server opens a fresh session, so a repeating job such as a nightly report needs neither a person to launch it nor a scheduler of your own. Access to the self-hosted product is requested through your Anthropic account team.

*Is the creation process different?*
No. Once your client points at your own server, you create the deployment the same way you would on the hosted service.

*Can a run use a repository or a file that I uploaded?*
It can't. A self-hosted server takes memory stores as the only kind of resource, and user messages as the only kind of initial event.

*Who cleans up after a run finishes?*
You do. Sessions of finished runs aren't archived by the server. On Kubernetes, each keeps its volume, which is 10 GiB unless `sandbox.workspace.size` has been changed. At that size, a deployment that runs every hour consumes another 240 GiB daily until you free those volumes.

*We replaced the built-in roles with our own authorization service. Does scheduling still work?*
No. With that setup the feature is unavailable, and deployments that already exist stop running with no alert to tell you. Start each session from a scheduler such as cron.

*Can a teammate edit my schedule while I'm away?*
Updating, unpausing and running manually are reserved for the creator. An administrator is able to read, pause or archive any person's scheduled deployment.